**Payment methods in the Claude Team to self-serve Enterprise migration**

Credit card is the only payment method supported while migrating from a Claude Team plan to a self-serve Enterprise plan. The payment step of the upgrade flow uses the information saved from previous Team plan payments, and clicking the pencil icon lets you change it if needed. The restriction applies to the migration itself. Once the organization is on self-serve Enterprise, it can choose a credit card, a debit card, or a bank transfer.